**Q: My harmless coding request to Claude Fable 5.1 came back with `stop_reason: "refusal"`. I assumed that value meant I'd sent something malicious. Is my integration broken?**

That value doesn't prove that your request was malicious or that your integration is faulty. Claude Fable 5.1 runs safety classifiers, and a response from the Claude API can carry `stop_reason: "refusal"` as a result. Benign coding requests can get this stop reason too. Those cases are safeguard false positives, meaning the safeguard triggered on a request that was harmless. Since a refusal is a possible outcome with Claude Fable 5.1 even for ordinary coding work, have your client check `stop_reason` and recognize `"refusal"` as one of the values it can receive.